**Comparing the Three Skills in Google Ads by Markifact**

Markifact's Google Ads by Markifact plugin for Claude includes one connector and three skills. The connector, itself named Markifact, connects to api.markifact.com. The skills are getting-started, google-ads and google-ads-audit, and each is described for a different kind of request.

| Skill | Purpose | When to use it |
|---|---|---|
| getting-started | Teaches how to use the Markifact plugin | Onboarding, or guidance on the plugin's workflow |
| google-ads | Works with Google Ads through Markifact | Reports, audits, reviews, research and account changes |
| google-ads-audit | Runs a full Google Ads audit through Markifact | When the user asks to audit a Google Ads account |

The subject of getting-started is the plugin itself. It explains how to discover and run marketing operations, how to select connections and accounts, and how to work with files.

Of the three, google-ads lists the widest range of uses. On the analysis side, these include Google Ads reports, account audits, search term reviews, wasted spend reviews and keyword research. On the editing side, they include changes to campaigns, ad groups, keywords, budgets and bids.

By contrast, google-ads-audit has a single job with a fixed structure. It scores 52 Google Ads audit checks across areas that include account settings, and it marks each check with one of three results: Pass, Evaluate or Fail.

Auditing is the point where two skills overlap. An account audit is one of many uses named for google-ads, whereas a full, scored audit is the whole purpose of google-ads-audit.